**Work still waiting after an outage**

Overnight, the proxy for Luis's three Claude Code runners went down. In the morning his developers report that their sessions sit in the queue and never start. His instinct is to swap out the runners right away.

The order matters. A runner fails a session when it can't connect to the self-hosted Agent Proxy and complete a TLS handshake within 5 seconds. On a small fixed fleet of runners, sessions can remain queued once every runner has failed them.

Luis should deal with the cause first: bring the Agent Proxy back, or fix the certificates if they were the problem. After that, he replaces a runner. He should also keep in mind that replacing a running runner interrupts its sessions.